Benchmark mode is a feature that Anthropic added to skill-creator in March 2026. It runs a standardized assessment using the author's own evals, the tests that check Claude does what is expected for a prompt. It tracks three measures: eval pass rate, elapsed time and token usage. An author can run it after model updates or while iterating on the skill. Evals and results stay with the author, who can store them locally, integrate them with a dashboard or plug them into a CI system.